The `customer-inquiry-intake` skill in Anthropic's Claude for Manufacturing plugin runs its bid/no-bid recommendation immediately on what is known and never waits for the customer. Most requests for quotation (RFQs) arrive with at least one gap, so blocking on answers would stall nearly all of them. While questions are open, the recommendation is provisional and names the specific unanswered questions that would change it, as in the skill's example: "Provisional bid. If the material is 4140 rather than 4130 this becomes a no-bid — we have never held this tolerance in 4140 on this process."